**Our code rewrites the top-level `system` string whenever session state changes. Cache hits collapse each time, even though the edit is one sentence. Why does such a small change cost so much?**

Position matters here, not size. In the Claude Messages API, the top-level `system` field sits ahead of every message. While it stays fixed, that placement is good for prompt caching, because the system prompt forms part of the stable prefix that later turns reuse. Once you edit it, the very beginning of the prompt differs, and the cache is invalidated for everything after it.

Keep `system` for instructions you know at the start. For ones discovered partway through a session, append a mid-conversation system message (`{"role": "system"}` in `messages`) on a supported model such as `claude-opus-5-5`, which leaves the cached prefix intact.